**Q: Our team talks things over inside Smartsheet all day. I assume Claude's Smartsheet connector sticks to cell data and can't touch those conversations?**

That assumption is mistaken. The Smartsheet connector for Claude has seven tools for comments and discussions. Comments are handled by `add_comment`, `update_comment` and `delete_comment`. Discussions are handled by `create_discussion`, `get_discussion`, `list_discussions` and `delete_discussion`.

The two sets don't mirror each other. The comment tools cover adding, updating and deleting. The discussion tools cover creating, getting, listing and deleting, and the connector's tool list in the Claude marketplace shows no tool named for updating a discussion.